**I told Claude "job 12 is running", got an empty response, and left it out. The job has now finished. Should I append the outcome to the same block?**

Replace the block instead. With async tools on the Claude Messages API, when the last `user` message holds a call's first running result and you now have the final one, send the final result alone. Carry over whatever identifies the work, such as the job ID:

```json
{
  "role": "user",
  "content": [
    { "type": "tool_result", "tool_use_id": "toolu_01", "content": "Job 12: 227 passed, 1 failed: test_login" }
  ]
}
```

The API would accept a single block combining both texts. The risk is behavioral: leftover wording that says the work is still running can lead Claude to call `wait` without reporting the outcome.